**Q: I switched my request to `claude-sonnet-5-6` and now get a 400 with `tool_choice` set to `any`. I thought every Claude model supported that?**

Not every model does. In the Claude API, `any` forces a call to one of your tools and `tool` forces a call to a named tool. Both types return a 400 error on the models that don't accept forced tool calls:

- Claude Fable 5.2 and Claude Fable 5.1
- Claude Mythos 5.2 and Claude Mythos 5.1
- Claude Opus 5.6 and Claude Opus 5.5
- Claude Sonnet 5.6 and Claude Sonnet 5.5

Claude Sonnet 5.6 is on that list, which explains your error. Leave `tool_choice` at its default, `auto`, state in the prompt when to use the tool, and check each response for a `tool_use` block. Claude Haiku 5.5 is an example of a model that does accept forced calls.